**How many waiting members did a decision answer?**

Several Claude Enterprise members can be waiting on the same connector when a verdict arrives. The Compliance API's Activity Feed keeps that number in `resolved_count`. The entry is written if a key approves the request via the Admin API's Connectors API (beta), giving `decision` the value `approved`, or if either an owner or a key turns it down, giving `dismissed`. The activity that carries these fields is `admin_connector_request_resolved`.